The Blender connector lets Claude do several kinds of work in an open Blender scene once the connection is running. Claude can read a complex node or modifier setup and explain it. It can batch-apply a change across many objects and clean out unused data. It can also write Python that adds new tools to Blender's interface. The connector is used from Claude Desktop with Blender running on the same machine; claude.ai in the browser does not support it.